Four grant types are valid for Zoom OAuth: `account_credentials` for Server-to-Server account authorization, `authorization_code` for user authorization, `urn:ietf:params:oauth:grant-type:device_code` for device authorization and `client_credentials` for chatbot client authorization. A request whose grant type Zoom does not support is corrected by switching to one of them. The zoom-oauth skill of the Zoom plugin for Claude (anthropics/knowledge-work-plugins) lists that failure as error 4705.